An engineer searching for a way to rewrite tool output in Rust, for example to attach `cache_control` for prompt caching, will find no runner hook to call. The beta tool runner that automates tool calls in several other Claude SDKs has no Rust version. Executing tools and adjusting their results before they go back to Claude are both left to the application's own code, in the pattern called the manual loop.